**API / Terraform read-only mode** is the claude.ai setting that turns on Claude Tag read-only mode, which limits manual changes in claude.ai and Slack. An organization owner switches it on. The control sits on the **Advanced** tab of Claude Tag's **Slack** page, at https://claude.ai/admin-settings/claude-tag/channels/slack?scopeTab=advanced. The mode serves pipelines that call the Claude Tag API, which is in beta for Claude Enterprise organizations only.